**Q: What states can a dream go through in the Claude API? I'm writing a polling loop and need to know when to stop.**

A dream in the Claude Dreams API (beta, sent with the `anthropic-beta: dreaming-2026-04-21` header) is an asynchronous job that reads a memory store and past sessions, then writes a reorganized version of that store. Its `status` field takes one of five values: `pending`, `running`, `completed`, `failed`, or `canceled`.

A new dream comes back from `POST /v1/dreams` as `pending`. Keep polling while it is `pending` or `running`. Stop on `completed`, `failed`, or `canceled`, because those three are final and the status doesn't change again. The Dreams API is in research preview, so request and response shapes may change without the deprecation period that stable endpoints get.